Of everything recorded in a privacy team's practice profile, the data processing agreement (DPA) playbook is the part users are asked to check hardest. The playbook records the team's contract positions, and the user needs to confirm that they were written down correctly. This request comes with a summary of what was heard in the setup interview, which Claude is told to show after writing the profile by the cold-start-interview skill in Anthropic's privacy-legal plugin from claude-for-legal.